**Does the Python SDK put a time limit on non-streaming calls?**

*Someone mentioned a "10-minute rule" for Claude. What is it, and why does it exist?*

It's a guard in the Claude API Python SDK. When you make a non-streaming request, the SDK estimates how long it will run, and if the estimate exceeds roughly 10 minutes, it refuses the request by raising `ValueError`. A large `max_tokens` value is what sets it off.

The reason is that idle connections drop, and a long non-streaming call leaves the connection idle while it waits for the full answer. Three things suppress the guard: passing `stream=True`, using `client.messages.stream()`, or explicitly overriding `timeout`.